Seeing which files exist, looking up details about one, and removing one are management tasks that go beyond moving files to and from the Claude Files API. The Anthropic Ruby SDK covers each of them next to `upload` and `download`, on version 1.64.0 or later and with no beta header. The matching calls are `client.files.list`, `client.files.retrieve_metadata` and `client.files.delete`.